**The shortcut of scaling to 1,568 px for Claude, and why it fails**

Shrinking a 1920×1080 screenshot until its long side is 1,568 px produces 1568×882, which costs 56 × 32 = 1,792 visual tokens (28×28 pixel patches). A standard-tier Claude model allows 1,568 tokens, so its actual size is 1456×819, and coordinates converted with the wrong size all land noticeably off target. Side length governs only elongated shapes like panoramas and tall phone screenshots. The size should be computed in code that tests both limits, because almost every photo or screenshot is bound by the visual token limit.